**`anthropic-version` and `anthropic-beta` headers on Get Review Case**

`anthropic-version` and `anthropic-beta` are the two optional headers of the Claude API's beta Get Review Case endpoint, `GET /v1/compliance/review/cases/{case_id}`, which reads one compliance review case (a record of messages that Anthropic flagged and sent to an organization to review). `anthropic-version` takes a string, for example `2026-10-21`. `anthropic-beta` takes an array of `AnthropicBeta` values. Both are marked optional for this endpoint.